Tracing a family tree, a genealogy agent searches one archive, reads the result, then searches the next, sometimes through twenty-five lookups in a row. After those long turns, the next Claude API request pays to process the conversation again, and no error appears.

The cause is a limit in prompt caching, the feature that reuses an already processed prompt prefix. A breakpoint is a block marked with `cache_control`, and each breakpoint walks backward at most 20 positions looking for an earlier cache entry. Long sequential tool loops, or many text or image blocks, can add more than 20 positions in one turn. The earlier entry then lies out of reach, and the request misses silently.

An intermediate breakpoint about every 15 positions in long turns keeps an entry within range.